**We do our accounting in euros, with decimals. Could a Claude Managed Agents session budget be something like 12.50 EUR?**

No on both counts. A session `budget` in the Managed Agents beta accepts `USD` only, and `amount` is an integer string counted in cents, with no decimal point. So `"500"` means $5, `"2500"` means $25.00, and $12.50 is written `"1250"`:

```json
"budget": {
  "type": "limit",
  "max_list_cost": { "amount": "1250", "currency": "USD" }
}
```

The budget is a hard cap, and it is measured against the session's list-priced spend. Set it on the CreateSession request, because a session that starts without a budget can't be given one later.